**Someone proposed raising `store.event_poll_interval` to `1s` across our self-hosted Claude Managed Agents servers. What would clients notice?**

Streams could lag more on events that a different server recorded. With `store.backend: postgres`, the only store where this setting applies, each server asks the database at this interval for the latest events in the sessions that its clients are streaming. An event written by another server waits at most about one interval before it reaches the stream.

At the default of `25ms`, that wait is at most about 25 milliseconds. At `1s`, it could be up to about a second, and each server would ask the database less often. The environment variable is `CMA_STORE__EVENT_POLL_INTERVAL`.